Kenji, a backend developer, keeps taking over from his AI coding agent and typing the changes himself. He is curious how a senior technical leader works day to day, and whether such a person still writes lines by hand.

DoorDash co-founder and CTO Andy Fang answered this when Boris Cherny asked about his setup in Anthropic's Office Hours interview. For coding, Fang said, he usually just uses the terminal, or he experiments with the desktop app.

His rule about manual work was explicit. Fang said he set a goal for himself not to write code manually, and so he tries to have the agent, Claude Code, "basically write everything." He framed this as a personal goal and something he tries to do. Kenji could copy the habit by handing each change to Claude Code rather than editing files himself.